**An agent that acts before it explains**

In agentic coding, Claude Opus 5.6 can begin issuing tool calls while the user still has no idea what it intends. An application willing to spend about 10 percent more output tokens, the increase seen in Anthropic's testing, can change that order; in those tests the plan reliably came first. The fix is a request for progress updates added to the system prompt:

```text
Before you start, tell the user in a sentence or two what you plan to do. While you work, give the user a short update alongside your next tool call whenever you start a major new part of the work, change your plan, or launch something slow.
```